A new intake coordinator at a health plan is handed a request with pages of clinic notes attached. Someone has to pull out the relevant findings and line them up against what the coverage policy requires.

Subskill 1, Intake & Assessment, is the part of the Prior Authorization Review Skill that does this groundwork. The skill belongs to Anthropic's experimental Claude for Healthcare plugin. Subskill 1 collects the prior authorization request details: member, service, provider, and clinical documentation. It extracts structured clinical data from that documentation and maps the clinical evidence to policy criteria. It then performs a medical necessity assessment and generates a recommendation of APPROVE or PEND. The recommendation is a draft, and a professional reviews it along with the supporting evidence before the case proceeds to the decision phase.